Code Mode is an experimental Claude Code feature, off by default, that changes how Claude uses its tools. With it on, Claude writes a piece of JavaScript that makes several tool calls in one step, and Claude Code runs that code in the session. Without Code Mode, Claude asks directly for tool calls such as Bash, Read, or Edit, and it reads each result before deciding what to do next. The feature needs Claude Opus 5.5, Sonnet 5.5, Haiku 5.5, Fable 5.2, or a later model.